**I started a Claude Code session seconds ago and it's not in the Compliance API local list. Did capture fail?**

Not necessarily. In the Claude Enterprise Compliance API, local sessions are those that run on users' machines, and new ones show up in results only after a short processing delay. The wait is typically a matter of minutes. The same delay applies to new messages in a session, so a transcript can trail the live conversation too.

A session that is absent right after it starts may simply still be processing. Query `GET /v1/compliance/apps/sessions/local` again after a few minutes before concluding that it went uncaptured.